Mei is a technical writer with three unrelated jobs for Claude this afternoon: fix broken links, update a changelog, and rewrite an install guide. She has been posting all three into one long Slack thread, but she wants them to run side by side.

In Claude Tag, Anthropic's Slack app, each thread is its own session with its own sandbox. Replies in one thread all continue that thread's single session, so Mei's three requests land in the same place. Parallel tasks belong in separate threads, the same way a Claude Code user runs them in separate terminal tabs. Mei should tag `@Claude` in three threads, one for the links, one for the changelog and one for the guide, and send follow-ups for each job to its own thread.